Files API expiry on Claude Platform has a direct effect on messages: once a file has expired, any Messages API request that references it fails. The expiry comes from `expires_in_seconds`, set at upload and not changeable later, and it is reported in `expires_at`. A developer who stores `file_id` values for later requests should pick an expiry that covers the whole period in which those requests will run.